**Following one Claude API call from Cloud Run, step by step (Anthropic Python SDK)**

A Cloud Run service with a user-managed Google service account attached can authenticate to the Claude API through Workload Identity Federation (WIF), which trades a Google-signed identity token for a short-lived Anthropic access token. This program sends one message to `claude-opus-5-6`:

```python
import os
import anthropic
import google.auth.transport.requests
import google.oauth2.id_token
from anthropic import WorkloadIdentityCredentials

AUDIENCE = "https://api.anthropic.com"


def fetch_google_identity_token() -> str:
    request = google.auth.transport.requests.Request()
    return google.oauth2.id_token.fetch_id_token(request, AUDIENCE)


client = anthropic.Anthropic(
    credentials=WorkloadIdentityCredentials(
        identity_token_provider=fetch_google_identity_token,
        federation_rule_id=os.environ["ANTHROPIC_FEDERATION_RULE_ID"],
        organization_id=os.environ["ANTHROPIC_ORGANIZATION_ID"],
        service_account_id=os.environ["ANTHROPIC_SERVICE_ACCOUNT_ID"],
        workspace_id=os.environ.get("ANTHROPIC_WORKSPACE_ID"),
    ),
)

message = client.messages.create(
    model="claude-opus-5-6",
    max_tokens=1024,
    messages=[{"role": "user", "content": "Summarize today's queue"}],
)
```

First comes Google's token. The SDK holds the function `fetch_google_identity_token` itself, which takes no arguments, and calling it yields an identity token that lasts roughly 1 hour. The function asks for the audience `https://api.anthropic.com`, so the token carries that value in its `aud` claim.

Second comes the exchange at `POST /v1/oauth/token`. The federation rule named by `federation_rule_id` states which tokens are acceptable, and its `match.audience` holds the same `https://api.anthropic.com` that the code requested. A successful exchange answers with `access_token`, a string that begins with `sk-ant-oat01-`, and `expires_in`, counted in seconds.

Third comes the Messages request. It is authenticated with the `sk-ant-oat01-` access token; the Google token's role is to be exchanged for that credential.

Teams that use Claude Models on Google Cloud (Anthropic managed) do not need this setup and authenticate with Google Cloud credentials.